**Once a Claude batch has ended, every request in it succeeded, right? My Go code only handles the success case.**

No, each request has its own outcome. With the Claude Message Batches API in the Anthropic Go SDK, `result.Result.AsAny()` yields one of four types, so use a type switch on each `result` that `stream.Current()` returns from `ResultsStreaming`:

```go
switch r := result.Result.AsAny().(type) {
case anthropic.MessageBatchSucceededResult:
    fmt.Println(result.CustomID, len(r.Message.Content))
case anthropic.MessageBatchErroredResult:
    fmt.Println(result.CustomID, r.Error.Error.Type)
case anthropic.MessageBatchCanceledResult:
    fmt.Println(result.CustomID, "canceled")
case anthropic.MessageBatchExpiredResult:
    fmt.Println(result.CustomID, "expired - resubmit")
}
```

The cases are succeeded, errored, canceled and expired. An expired request should be resubmitted. Code that looks only for success would skip the other three without telling you.